Workflow runs leave the session's agent free in Claude Managed Agents (beta). A run is the execution of a workflow, the program that the agent writes to run many agents, and the server carries it out in the background. Meanwhile the agent that the session runs can keep working or end its turn, and it can check on the run. A session is not limited to one run either, since several can be open at the same time.